**Does Claude need to be told who wrote the text in a tool result?**

*I'm new to Claude Platform. My tool hands back raw message bodies with nothing around them. Is anything missing?*

A note of origin is missing. When a result passes on third-party text, have your code add a statement of where it came from to that same result. In Python, for example:

```python
content = f"The following text is the body of an email from an outside sender.\n\n{body}"
```

Your application adds the label, and the labeled text goes in the `tool_result` block. Labeling lowers the risk of prompt injection, where outside text tries to redirect Claude or pose as an async call's result, but doesn't remove it. Risky steps still need checks in your own code.